Whether a tool reads or changes data, and whether order matters, decides how an application should run the several tool calls that Claude requests in one Messages API response. Tools that modify data or have a required sequence may be better executed one by one. Independent, read-only lookups, such as checking the weather and a permit for the same job site, are the case where running parallel tool calls at the same time is usually safe.